Someone who keeps nonprofit data in Blackbaud and wants to search it, explore it or run queries on it from inside Claude can find a plugin for that job in the Claude marketplace on claude.com. Besides querying and exploring, the marketplace listing names a further activity, combining Blackbaud data, and says that this work happens directly from Claude. The plugin is listed under the name Blackbaud.